**Five turns of thinking: which can be dropped?**

Take a Claude API conversation on Claude Sonnet 5.6, a model with preserved thinking, with one thinking block in each of five turns. Dropping blocks 1 and 2, blocks 4 and 5, or all five fits the rules. Dropping only block 3 does not, because block 4 records that it was produced after block 3, and the blocks past the gap become invalid. Claude no longer has the dropped reasoning, and dropped blocks shouldn't be restored. The rule for leaving out thinking permits no gap in the middle.